`Params`, reached as `runner.Params` on the Claude API Go SDK's beta tool runner (`BetaToolRunner`), can be changed while the loop is in progress, but its reach is limited to requests sent afterward. A tool call that Claude has already made is outside that reach: the runner executes it regardless of the edit. For blocking a call, the working mechanism is a check at the top of the tool's handler that returns an error before any work starts.